**How many different things can a 503 mean on the Compliance API endpoints for local sessions, and how do I tell them apart?**

There are four such conditions on these endpoints, which cover sessions that run on users' machines. All four carry the type `overloaded_error`, so the message text is what separates them:

1. "The local-sessions index is temporarily unavailable": listings are briefly unavailable.
2. "Captured content is temporarily unavailable": transcript content can't be returned right now.
3. "cannot currently evaluate retention overrides": a retention or data-handling setting couldn't be evaluated yet.
4. "The tags of one or more sessions can't be read right now": session tags are unreadable.

This is an exception to the usual Compliance API rule of matching on status code and `error.type`. It matters because the fixes differ, and messages might be reworded over time.